A study coordinator at a device trial site learns that a participant had an incident nobody planned for. She wants to know whether it belongs in a special reporting category beyond ordinary side effects. The clinical-trial-protocol skill, a Claude Code skill in Anthropic's GitHub repository anthropics/healthcare, covers this in protocol Section 8.4. It defines an unanticipated problem involving risks to participants or others, per OHRP/FDA, as any incident, experience or outcome that meets ALL three criteria:

1. It is unexpected, meaning its nature, severity or frequency is not described in the protocol, consent form, investigator brochure or device labeling.
2. It is related or possibly related to participation in the research.
3. It suggests the research places participants or others at greater risk of harm than previously known or recognized.

If her incident meets only two criteria, it falls outside this definition.